**Q: My understanding is that Anthropic's lead-finder skill looks up people at target companies by job title instead of by name. Have I got that right?**

Yes. The sourcing guide for the lead-finder skill in Anthropic's Small Business plugin says to pull contacts by title rather than by name when searching Apollo. For SMB (small and medium business) targets, it names five decision-maker titles worth searching: owner, president, general manager, operations manager, and facilities manager. That list comes with a caution that titles vary enormously by trade. To account for the variation, Claude is told to check what the business owner's existing contacts are called and to search for those titles.